**`tool_addition` with a custom `wait` definition replaces the wait tool**

`tool_addition` blocks change tools partway through a Claude Messages API conversation. When one defines a custom tool named `wait`, that tool takes the place of the async wait tool, and later references to `wait` don't restore the original. Two remedies exist. One is renaming the custom tool in every block that defines it, plus its earlier calls in `messages`. The other is removing the defining block, which is an option only when Claude never called that custom tool.